A brand designer at a furniture company works with vector shapes, Figma files, and carefully chosen typefaces. She is checking whether a video plugin for Claude has any tools that touch imports or fonts before she suggests it to her team.

The tool list for Picsart Media Studio, a plugin in the Claude marketplace, includes two names with `import` and two with `fonts`:

```
picsart_media_import_figma_paint
picsart_media_import_svg_path
picsart_media_discover_fonts
picsart_media_list_fonts
```

It also includes these four:

```
picsart_media_expand_scene_ref
picsart_media_get_capabilities
picsart_media_get_recipe
picsart_media_get_scene_schema
```

The import tools name Figma paint and SVG paths. Two in the second group mention scenes, the editable results that the plugin builds from plain-language requests and that users can refine and render again. All eight appear on the listing as names, without descriptions of their inputs.